**Questions and answers: Enterprise default models and Claude Code**

*Does the default model of a Claude Enterprise organization reach Claude Code?*
Yes. Claude Code is among the products whose new conversations start on the default, provided the model is available there and the member's CLI is version 2.1.199 or later. Earlier CLI versions don't pick up the organization default.

*We set a specific default, and some developers lost other models from their picker. Why?*
Claude Code versions 2.1.196, 2.1.197, and 2.1.198 had a bug in which a specific organization default caused other enabled models to disappear from the model picker in the CLI and the VS Code extension. An update to 2.1.199 or later resolves both the missing models and the ignored default.

*We turned on the model router (beta). Does Claude Code now start on Auto?*
No. Auto replaces the organization or custom role default in the unified Claude experience, for members who have it. In other products, Claude Code included, your configured default model still applies.

*Does "Always start with the default model and effort level" work in Claude Code?*
It does, along with chat, Cowork, Claude for Office, Claude Design, and Claude Science. With the setting on, each new conversation begins on the default model at the default effort level. A developer can change either one during a conversation, and the next conversation returns to the default. The exception concerns members with Auto, whose new web and desktop chats in the unified Claude experience start on Auto.

*What happens when the default itself changes while that setting is on?*
New conversations follow it. If the default moves to a newer version of the chosen model, every user's next conversation starts on the newer version.